`cloudformation-to-pulumi` is a skill in the Pulumi plugin for Claude. It converts, migrates or imports AWS CloudFormation stacks or templates into Pulumi programs. According to its description, the skill should be loaded whenever a user wants to move from CloudFormation to Pulumi or to convert a CFN template, where CFN is short for CloudFormation.